Five QuickBooks Profit and Loss (P&L) fields are used downstream by the month-end-prep skill in Anthropic's small-business plugin:

| Field | Meaning |
|---|---|
| `TotalRevenue` | Top-line revenue |
| `GrossProfit` | Revenue minus COGS (cost of goods sold) |
| `GrossProfitMargin` | Computed as GrossProfit / TotalRevenue |
| `NetIncome` | Bottom line |
| `TotalExpenses` | Operating expenses subtotal |

The skill's QuickBooks reconciliation reference describes `GrossProfitMargin` as a value to compute, by dividing gross profit by total revenue.